OpenTelemetry spans are supported in Claude Managed Agents sessions with async tools, but they don't cover everything that runs. A script, which makes calls during such a session, has no OpenTelemetry span of its own. The span of a call that the API runs is placed under the turn span in which that call runs. Managed Agents is in beta and uses the `managed-agents-2026-04-01` beta header.